# Questions and answers: Slack context in Claude Code agent compliance activities

Three fields in the Compliance API activity feed (`GET /v1/compliance/activities`) tie Claude Code agents and the agent proxy, which injects credentials into sessions' requests, to Slack.

**Which Slack conversation led to a cloud credential exchange?**
Read `slack_threads` on the `ccr_agent_proxy_anthropic_oidc_token_exchanged` activity. For a session that originated from Slack, it lists the threads in the session's provenance, with a limit of 64 entries. Every entry has `channel_id`, `team_id` (the workspace), `enterprise_id` and `thread_ts`.

**Why do some entries have blanks?**
A workspace that is not part of an Enterprise Grid has an empty `enterprise_id`. An empty `thread_ts` means no thread is recorded, which happens for a session bound to a whole channel or one that started before its thread existed.

**Did a channel rule give the session access to a credential's profile?**
Check `grant_source` on a `ccr_agent_proxy_anthropic_oidc_token_minted` activity whose `issuance_path` is `broker_report`; other events, and those published before the field existed, do not have it. "bundle_attach_rule" means a rule attached the profile to the session's Slack channel. "profile_binding" means a binding, such as one to the organization or agent, covers the session, and it is reported even if a rule also applies. "unspecified" is also listed, and more values may be added.

**Was this agent removed because of its workspace's agent?**
On `ccr_agent_deleted`, a set `cascaded_from_agent_id` names the Slack workspace's dedicated agent whose deletion attempt caused the removal. A direct deletion leaves it unset.

**Does that prove the workspace's agent is gone too?**
No. Its deletion may have failed after the cascade committed. A separate event with that ID in `agent_id` is the confirmation.